A leather-goods maker is planning a clip in which a model holds up a wallet, and he is unsure which details belong in text and which belong in photos. The QuickDesign skill, part of the quickdesign plugin in anthropics/claude-plugins-community, draws the line for Seedance 2.0 Reference-to-Video prompts. `@Image1`, the first photo passed with `--reference-image`, carries identity (face, hair, body type), wardrobe and accessories, lighting and mood, and setting, which gets only a "same setting" pin in words. The skill notes that re-describing wardrobe causes drift and describing lighting competes with the visual. Product details such as stitching, a label or an engraving come from further photos, `@Image2` and `@Image3`, and never from prose. Words are for action, written new for each segment, and for dialogue as quoted speech. A wider or closer framing can be expressed in words or through a per-segment edited reference.